Is flipping the effort level in the middle of a chat a theoretical risk or a real expense? A developer of a contract-negotiation practice app asks because her sessions on the Claude Messages API carry a long scenario briefing on every turn.

There is a direct measurement. A raw-API probe on a current top-tier Claude model re-billed the full prefix on 3 of 3 mid-conversation switches of the top-level effort. It re-billed that prefix on none of 9 continuations that kept the same effort. The cause is that top-level effort shapes the rendered prompt, so a change can invalidate all or part of the prompt cache. For her app, the briefing is part of the prefix at stake. She should run the same comparison on her own model, watching `cache_read_input_tokens` on the turn after a switch and on turns without one.